**Running `claude-opus-5-5` in fast mode from C#**

Developers who want fast mode for `claude-opus-5-5` on the Claude API can keep using the ordinary, non-beta message creation call of the C# SDK. The model, the token limit and the messages are set in the usual way on `MessageCreateParams`, and the object is passed to `client.Messages.Create`. One more assignment in the initializer does the enabling: `Speed = Speed.Fast`.

```csharp
var request = new MessageCreateParams {
    Model = "claude-opus-5-5", MaxTokens = 4096,
    Speed = Speed.Fast,
    Messages = [new UserMessageParam { Content = "Suggest a name for this variable." }],
};
var response = await client.Messages.Create(request);
```